**Questions and answers: network policy and packages in Claude API cloud environments (beta)**

*What network policies can a `cloud` environment have?*
Two. The `networking` field of the config is either `{"type": "unrestricted"}`, for unrestricted network access, or an object with `"type": "limited"`. The limited form is governed by three fields named `allowed_hosts`, `allow_mcp_servers` and `allow_package_managers`.

*What does a complete request with a limited network look like?*
This body, sent to `POST https://api.anthropic.com/v1/environments`, creates a Python environment with restricted network access:

```json
{
  "name": "python-data-analysis",
  "config": {
    "type": "cloud",
    "networking": {
      "type": "limited",
      "allow_package_managers": true,
      "allowed_hosts": ["api.example.com"]
    },
    "packages": {"pip": ["pandas", "numpy"]}
  }
}
```

*Why is no package registry listed in `allowed_hosts`?*
`allow_package_managers` covers that need. It permits outbound access to public package registries (PyPI, npm and others) on top of the hosts in the array.

*Could `allow_package_managers` be dropped from that body?*
No. On creation the field defaults to `false`, and it has to be `true` when `packages` are specified, as they are here with `pandas` and `numpy`.

*Does omitting a field mean the same thing on update as on creation?*
It does not. The request fields of the `cloud` config and of the `limited` network params default to null, and on an update any omitted field preserves its existing value. An update to the environment above that leaves out `allow_package_managers` keeps it at `true`. Leaving out `networking` or `packages` altogether retains the current policy or the current package configuration.